**Q: Headers for approving a spend limit increase request via the Claude API?**

A typical curl call to the Approve Spend Limit Increase Request endpoint sends three. `Authorization: Bearer $ANTHROPIC_API_KEY` authenticates the call with your key, `Content-Type: application/json` declares the JSON body, and `anthropic-version: 2026-10-21` sets the API version. The `anthropic-version` header is optional for this endpoint.

```bash
curl https://api.anthropic.com/v1/organizations/spend_limit_increase_requests/$SPEND_LIMIT_INCREASE_REQUEST_ID/approve \
    -H 'Content-Type: application/json' \
    -H 'anthropic-version: 2026-10-21' \
    -H "Authorization: Bearer $ANTHROPIC_API_KEY" \
    -d '{"amount": "50000", "period": "monthly"}'
```

Note the double quotes around the `Authorization` header, which let the shell expand `$ANTHROPIC_API_KEY`. The ID of the pending request goes in the URL path, and the new per-user limit goes in the body.